Permission to attest on the Security posture page in claude.ai does not guarantee that each attestation is saved, because the page can turn one down on account of its comment. Changing who submits it is no remedy. Role has no effect on such a refused save, which applies to an **Owner** just as it does to a member who attests through a custom role.